An `anthropic_beta_vault` is declared with an ordinary Terraform `resource` block in the Anthropic Terraform provider (public beta). The block below sets the required `display_name` and writes the optional `metadata` as a map. The label `example_beta_vault`, the name `"Example vault"` and the `environment` pair are sample values from the provider's documentation.

```terraform
resource "anthropic_beta_vault" "example_beta_vault" {
  display_name = "Example vault"
  metadata     = { environment = "production" }
}
```